The example driver in the Browser Toolset Quickstart (anthropics/claude-quickstarts) omits many things. The tools it leaves out are screenshots, scrolling, typing, form input, find, tabs, uploads and downloads, console and network reads, and JavaScript execution. It also lacks modifier keys on clicks, support for more than one tab, and cleanup after Ctrl-C; in TypeScript the temporary profile directory is left behind. The README states that a production driver needs most of what the example leaves out.